Enterprise Frontier Safeguards (EFS), in beta, operates at the workspace level on Claude Platform. Once it is turned on for a workspace, it applies to every request to every model in that workspace. An organization that wants EFS for only part of its traffic uses separate workspaces. The Default Workspace can't use EFS.